Trying a setting to see how it affects wait time is different from deciding to use it. For a Claude API application, a trial setting has two proper homes: behind a flag, or inside a test runner. An edit that has been written but not yet measured has the standing of a proposal and nothing more. Both conventions come from the ground rules of the `/claude-api latency-optimize` workflow in the claude-api skill.